**Keeping a connector's app out of every member's Claude conversations**

To stop an interactive connector's app from opening for anyone in a Team or Enterprise organization, an Owner marks each of the connector's interactive tools as **Blocked**, a restriction that members can't override. The label to look for varies: it reads either **Tool permission restrictions** or **Tool permissions**, and on a page with tabs it sits under **Tools** or **Configuration**. An empty tool list means the Owner has to connect the connector with their own account first. All of this is found by selecting the connector at https://claude.ai/admin-settings/connectors, the **Organization settings > Connectors** page.